`cost_usd` can be added to an eval built with `/claude-api build-eval` after setup, even when cost was not among the metrics first picked. The picked side-channel metrics for the Claude app, stored as `perf_fields` in `_state.json`, only determine what is displayed. The eval runner records `model` and `usage` regardless of that selection, which is what makes the later addition possible.